**What source name do I register for tracing the Anthropic C# SDK, and is that asterisk I saw in a teammate's code a typo?**

The asterisk belongs there. On your application's OpenTelemetry tracer provider, make this call:

```csharp
AddSource("com.anthropic.sdk.csharp*")
```

It adds the SDK's sources to the provider, and the name ends in `*`, so copy the string exactly.

After your application has added those sources, the Anthropic C# SDK emits a span for each request that it sends. The registration happens on the tracer provider in your own application. Sending the spans on to your observability platform is a further part of the OpenTelemetry setup.